Restricting an MCP server to some of a customer's agents takes more than an issuer match, since an issuer-only check admits all agents in that organization. With Claude Managed Agents workload authorization grants (short-lived agent JWTs, in beta and by request), the authorization server enforces the customer's policy in the caller check, which can filter on the `workspace` or `agent_id` claim. Treat the pair of `iss` and `sub` as the agent's identity, and keep `nickname` out of access decisions.